A fintech team sends its Claude Code requests through an LLM gateway, configured with the `ANTHROPIC_BASE_URL` environment variable. Their network engineer, Kofi, proposes blocking `api.anthropic.com` at the proxy because everything seems to flow through the gateway. Several developers use fast mode.

Kofi should keep `api.anthropic.com` reachable through the proxy for those developers. Claude Code has a fast mode availability check, and when it sends that check, the request goes to `api.anthropic.com` through any configured HTTP proxy. It never goes to the gateway, whatever `ANTHROPIC_BASE_URL` points at. There are cases in which Claude Code doesn't send the check, but when it does, that host is the destination.

In practice Kofi allows two routes: the gateway for model requests, and `api.anthropic.com` through the proxy for the fast mode availability check.